**Q: A coworker told me that people at Shopify who aren't engineers have been building internal tools with Claude Code. Is that accurate?**

Your coworker is right, according to Anthropic's case study on Shopify. It reported that engineers and non-engineers alike used Claude Code to build and deploy internal tools, creating sophisticated applications in minutes rather than days. The case study singled out employees who weren't front-end developers: they could build professional interfaces and workflows that previously required specialized expertise. It described this as helping to democratize tool creation across the company. This internal use is separate from Sidekick, the AI commerce assistant that Shopify built for its merchants with Claude on Google Cloud.